Assuming that conversations vanish once a job finishes, the author of a home-renovation estimator never thought about cleanup. Her agent chats with homeowners while slow supplier-price lookups run, and she now asks what remains afterward.

Her app uses async tools in Claude Managed Agents, the beta feature that lets an agent respond while its tool calls are running. A session is a stateful resource, and its transcript persists until she deletes it. Finishing the lookup or ending the chat does not remove it, so any cleanup she wants has to be a deletion that she performs.

The feature's data handling status matches this: async tools in Claude Managed Agents are not eligible for zero data retention (ZDR). The one exception is self-hosted Managed Agents under Legacy ZDR. Unless her deployment falls under that exception, she should treat it as outside ZDR.